Every survey cycle, Aisha copies team lists out of the HR system by hand and scrolls through a chat channel looking for comments that employees posted there. She would like Claude to reach those tools itself.

Claude Cowork does this through connectors, which let Claude work directly with her systems. She adds one connector for each tool she wants Claude to use, and she controls permissions and access. Three are suggested for engagement survey analysis:

- **Gusto** pulls headcount and team structure so that themes break down by org, tenure and manager.
- **Google Drive** is also on the suggested list.
- **Slack**, which is optional, reads the open-ended responses dropped in the survey channel.

Because her colleagues do leave comments in a Slack channel, Aisha connects all three. A team without such a channel can leave Slack out.